# Questions and answers about Claude Code's `system/api_retry` event

**When does it appear?** In the `stream-json` output of `claude -p`, Claude Code emits it after an API request fails with a retryable error and before the retry is made. Its `type` is `"system"` and its `subtype` is `"api_retry"`. A custom interface can use it to show retry progress.

**Is every retry announced?** There is one exception. From v2.1.246, a `401` or `403` that rejects an `apiKeyHelper` credential leads to two quiet retries, and the event shows up from the third consecutive retry onward. The quiet ones still add to `attempt`.

**How far along is the retry sequence?** Compare `attempt` (numbered from 1) with `max_retries`, the total allowed for this failure's cause. `retry_delay_ms` is the wait before the next attempt. The event also has a unique `uuid` and a `session_id`.

**Why is `error_status` `null`?** It normally holds the HTTP status code of the failed attempt, and `null` means that attempt got no HTTP response from the API.

**What is `no_response`?** This optional object, available from Claude Code v2.1.261, exists only when response headers did not arrive in time. `waited_ms` reports the failed attempt's wait, and `retry_wait_ms` reports how long the retry will wait.

**What is `usage_limit`?** It is another optional object, available from v2.1.348. It exists only while a retry is waiting for a usage limit to reset and `CLAUDE_CODE_RETRY_WATCHDOG` is set. `resets_at` gives the reset time in Unix seconds, and `rate_limit_type`, when present, names the limit, for example `seven_day`.